"Covered" has a specific meaning in Claude Platform's Access Transparency: when Anthropic personnel access content that came from a covered surface, an `anthropic_access` event is generated for the Compliance API Activity Feed. Four surfaces meet that definition. They are the Claude API at `api.anthropic.com`, Claude Code when it uses an API key, Claude Platform on AWS, and Claude Models on Google Cloud (Anthropic managed). The Message Batches API and the Files API are not covered, despite being served from `api.anthropic.com`.